If the default 5-minute TTL (time to live) suits an application's prompt cache, Go code does not have to spell out a duration for the Claude API. The Claude Go SDK has a helper that builds a cache marker with that default, and the system prompt block below uses it. The helper is `anthropic.NewCacheControlEphemeralParam()`.

```go
System: []anthropic.TextBlockParam{{
    Text:         longSystemPrompt,
    CacheControl: anthropic.NewCacheControlEphemeralParam(), // default 5m TTL
}},
```